**Decision guide: where a citation belongs in a clinical-trial-protocol reference list**

Step 4 of Anthropic's clinical-trial-protocol skill (anthropics/healthcare repository) has Claude sort a protocol's references into six lettered categories. These questions place each citation.

**Is it an FDA guidance document relevant to the indication or intervention?** It goes in category A, which holds 5-10 entries.

**Is it a similar trial that informed the protocol design?** Category B takes 10-20 of these. Each citation gives authors, title, journal, year, volume and pages, plus the ClinicalTrials.gov NCT identifier.

**Is it an FDA record about a device?** Category C, with 5-10 entries, exists only if the intervention is a device. It includes the predicate device's 510(k) Summary with its K number, the De Novo Classification Order with its DEN number, the FDA classification with its product code, and Class II Special Controls Guidance.

**Is it a publication on the disease, the intervention's mechanism or prior studies?** It belongs among the 10-20 items of background literature in category D, cited in AMA or Vancouver style.

**Does it document the intervention itself?** Category E, intervention documentation, holds 2-5 entries.

**Is it a regulation or an ethical standard?** Category F holds 5-10 regulatory references. The skill lists 21 CFR Part 50 (Protection of Human Subjects), 21 CFR Part 56 (Institutional Review Boards), ICH E6(R2) Guideline for Good Clinical Practice (November 2016) and the WMA Declaration of Helsinki (2013). A drug trial cites 21 CFR Part 312, and a device trial cites 21 CFR Part 812. Additional relevant FDA/EMA guidance may follow.